**Account-Wide Reports in the Zoom Meetings API**

The Zoom plugin is a partner-built Claude plugin in the `anthropics/knowledge-work-plugins` repository. Its Meetings API reference, `partner-built/zoom-plugin/skills/rest-api/references/meetings.md`, is an endpoint inventory that mirrors Zoom's official API Hub OpenAPI document. It groups endpoints by tag, and the Reports tag holds 23 operations. Every one of them is a GET request whose path begins with `/report/`, relative to the base URL `https://api.zoom.us/v2`. Each operation also has an operation ID, the name shown in parentheses below.

Many Reports paths carry no meeting, webinar or user ID, and most of those fall into three families.

*Usage and billing.* `GET /report/daily` returns the daily usage report (`reportDaily`), and `GET /report/cloud_recording` returns cloud recording usage (`reportCloudRecording`). Telephone reports come from `GET /report/telephone` (`reportTelephone`). Billing has two endpoints: `GET /report/billing` (`getBillingReport`) and, for invoices, `GET /report/billing/invoices` (`getBillingInvoicesReports`).

*Activity and logs.* Sign-in and sign-out activity is at `GET /report/activities` (`reportSignInSignOutActivities`). Operation logs are at `GET /report/operationlogs` (`reportOperationLogs`), meeting activities at `GET /report/meeting_activities` (`reportMeetingactivitylogs`), and remote support at `GET /report/remote_support` (`Getremotesupportreport`).

*Past and future.* `GET /report/history_meetings` gets the history meeting and webinar list (`Gethistorymeetingandwebinarlist`), while `GET /report/upcoming_events` gets the upcoming events report (`reportUpcomingEvents`).

A full request joins the base URL to the path:

```
GET https://api.zoom.us/v2/report/daily
```

Scope names are defined per operation, so the reference tells developers to check the API Hub operation page for the exact scopes before implementation.